**Welcome note: your first day with our two Claude workspaces**

Hi Dmitri,

Our team keeps agents in two Claude Platform workspaces, one for experiments and one for the support product. You'll manage both with `ant`, the CLI for the Claude API.

An interactive login token covers one organization and one workspace at most, and the API lists only what lives in that workspace. So make a named profile (a stored login) for each. Logging in creates the profile when it isn't there yet:

```sh
ant auth login --profile experiments
ant auth login --profile support
```

Each named login becomes the active profile, so choose your everyday default afterwards. Reach the other workspace one command at a time:

```sh
ant profile activate experiments
ant --profile support models list
ANTHROPIC_PROFILE=support ant models list
ant profile list
```

The middle two lines both use `support` once, and the last line shows the profiles you have. If an agent, session or file you made seems to be gone, suspect first that your token is for the other workspace.

One warning, since you told me your shell exports an API key from a side project. A leftover `ANTHROPIC_API_KEY` or `ANTHROPIC_AUTH_TOKEN` beats every profile, and no `ant` authentication trap is more common. Watch stderr, where `ant` notes the override. From version 2.17.0 a profile given with `--profile` escapes it, but the activated default and `ANTHROPIC_PROFILE` don't. Until you unset the variable for good, drop both variables per command:

```sh
env -u ANTHROPIC_API_KEY -u ANTHROPIC_AUTH_TOKEN ant models list
```

See you at stand-up,
Lena